A business school student preparing for interviews wants to know whether AI in finance is confined to trading floors or reaches the people who process paperwork too. Anthropic's guide "Claude for the financial industry" addresses this in its chapter of real-world examples, titled "Building an AI-first financial enterprise." The guide says Claude is changing how financial services teams work across a range that runs from investment banking to wealth management to insurance. It adds that firms adopting AI in their workloads, whether front-office or back-office, are reporting meaningful shifts in two things: how analyst and specialist hours are spent, and how efficiently work gets done. The student can cite the four firms the guide names as examples: AIG, IG Group, Commonwealth Bank of Australia and Moody's. These shifts are Anthropic's account of what adopting firms report.